Claude Sonnet 3.7 combined two styles of response in one model when it launched on February 24, 2025. It could produce near-instant responses, or it could show its extended thinking step by step. At that launch Anthropic called Claude Sonnet 3.7 its most intelligent model yet, a description that applied to the Claude lineup as it stood on that date.